**Q: While auditing, Claude will surely hit things it can't settle alone, like two teams' rules that clash. What happens to those in single-agent-loop-kit?**

They go into the part of `single-loop/PLAN.md` titled "Open questions for owners". The audit step of Anthropic's single-agent-loop-kit names three kinds of item for it: conflicting rules, unclear ownership, and tools that could return less. The last kind matters for verdicts. A subagent may seem to need its own context because it reads a lot, but if its tool could filter, search or paginate, the better plan is often to fold the subagent into the main agent with a better tool. Claude puts that to the owner as an open question.